**We've got data jobs that run through several stages, cleanup first and analysis at the end. Does Snowflake offer Claude-based agents for that kind of thing, and can we see what they're doing and limit what they cost?**

Snowflake's answer to this is Cortex Agents, which are powered by Claude. Customers build and deploy them to automate multi-step data workflows, covering the stages from preparation through to analysis. On visibility and cost, Snowflake's Claude Marketplace listing says the agents run on governed data "with observability and spend controls." The listing files this capability under "AI agent automation" and names Cortex Agents as one of three Claude-powered Snowflake products, together with Snowflake CoCo for coding and Snowflake CoWork for plain-English analytics.